**`AnthropicSelfHostedEnvironmentAccess` on Claude Platform on AWS**

`AnthropicSelfHostedEnvironmentAccess` is the managed policy to attach to a worker's principal when you run a self-hosted Claude Managed Agents (beta) environment on Claude Platform on AWS, where such environments are supported. The worker, which executes tools on your infrastructure, authenticates with AWS IAM (SigV4) or with an API key generated in the AWS Console. Console-generated environment keys do not work against the AWS endpoint.